**What an ID starting with `tkey_` refers to**

An identifier with the prefix `tkey_` in a Claude Admin API response is the `id` of a project tag key. The ID is separate from the name that shows up in a project's `tags`, which is held in the field called `key`. Such an object can also be recognized by a `type` value that is fixed at `project_tag_key`. All three fields belong to `BetaProjectTagKey`, part of the project tags beta available to eligible Claude Enterprise organizations.